**Q: What does an uncached baseline look like? I need something to compare prompt caching against.**

Send the request without any `cache_control` parameter. In the Claude Cookbook prompt caching tutorial (August 14, 2024), the baseline call to `claude-sonnet-4-5` through the Anthropic Python SDK omitted it, and Claude processed all of the roughly 187k input tokens normally. Here `book_content` holds the text of Pride and Prejudice and `TIMESTAMP` is `int(time.time())`:

```python
messages = [{"role": "user", "content": [
    {"type": "text", "text": str(TIMESTAMP) + "<book>" + book_content + "</book>"},
    {"type": "text", "text": "What is the title of this book? Only output the title."},
]}]
response = client.messages.create(model="claude-sonnet-4-5", max_tokens=300, messages=messages)
```

That call took 6.86 seconds and reported 187,363 input tokens and 8 output tokens.